**Which Compliance API activity answers the question?**

`GET /v1/compliance/activities` returns many activity types, and the `activity_types[]` query parameter narrows the list. This guide maps common questions to the type that answers them.

**Was browser single sign-on for Claude for Intune switched on or off?** Filter for `parent_organization_settings_updated` and look in its `updates` array for an entry of type `claude_for_intune_browser_sso_enabled`. The setting belongs to the parent organization and applies to all of its organizations. The entry's `previous_value` and `current_value` are optional booleans or null.

**Which domains gained or lost Microsoft sign-in?** The same activity applies, with an entry of type `microsoft_login_domains`. It records a change to the list of the parent's verified email domains that have Microsoft sign-in enabled, and its two values are optional arrays of strings.

**Did a payment method change?** Choose `payment_method_updated` for an update to the organization's default payment method. Choose `payment_method_removed` for the removal of a saved one.

**Did a user complete phone verification?** `phone_code_verified` shows a successful verification. `phone_code_sent` shows only that the user requested a code.

**What happened to an agent on the API platform?** Use `platform_agent_created`, `platform_agent_archived` or `platform_agent_deleted`, and match on `agent_id`, a string like `"agent_01HX..."`.

**Was a project or skill shared with someone who hasn't joined yet?** `pending_share_created` covers a share made for an email address that isn't yet an organization member. It reports `invitee_email`, `resource_id` (the resource's tagged ID), `resource_type`, and the `role` to be granted once the invitee joins.